**Signature is good. So the offline Claude Desktop `.deb` is definitely the right file for my devices?**

Not yet. The signature doesn't tell you which package the file is, so a passing `gpg` check leaves the version and architecture unconfirmed. For the offline Linux package of Claude Desktop on third-party (3P), run this as well:

```bash
dpkg-deb -f claude-desktop-offline.deb Version Architecture
```

Check the output on three points. The version must be the one you expect. It must end in `+offline`. The architecture must match the target devices: `amd64` for x64 devices, or `arm64` for Arm devices. Note the naming difference for x64, where the download command uses `x64` but `dpkg-deb` reports `amd64`.